"At what point does it start condensing?" asks the product lead of a craft-brewery batch assistant. The developer switched on automatic summarizing of older turns, ran a test chat of thirty short messages about hop schedules, and saw nothing get summarized.

Nothing is wrong with that result. Compaction, the beta Claude API feature that summarizes earlier context on the server, has a trigger counted in input tokens, and its default is 150K. Thirty brief messages stay well below that figure. Once compaction is enabled, summarization happens automatically when a request's input reaches the trigger, so the TypeScript code needs no step that starts it.

When it does fire, the API returns a `compaction` block that must go back on later requests, so the app appends `response.content` and not only the text. Supported models are Fable / Mythos 5/5.1/5.2, Opus 4.6+ and Sonnet 4.6+.